**`new_tab` and `switch_tab` both set the active tab**

`new_tab` and `switch_tab` are the two tab members of the Claude API's browser use tool (`browser_toolset_20260801`) whose job includes choosing the active tab. `new_tab` takes no input, opens a tab and activates it. `switch_tab` activates an existing tab, named by its required `tab_id`. The other two tab members are `list_tabs`, which reports the inventory, and `close_tab`, which closes one. Your application executes all four in its own browser. The main fields of a switch call look like this:

```json
{
  "type": "tool_use",
  "name": "switch_tab",
  "toolset_name": "browser",
  "input": { "tab_id": "tab-2" }
}
```